**On the simple related/not related scale in the clinical-trial-protocol skill's NIH/FDA template, is timing alone enough to call an adverse event "Related"? I read it that way.**

You read it correctly. The binary example in the template from Anthropic's clinical-trial-protocol skill joins its conditions with "or". An adverse event is "Related" if it is known to occur with the study intervention, if there is a reasonable possibility the intervention caused it, or if a temporal relationship exists between the two. Reasonable possibility means there is evidence suggesting a causal relationship. "Not Related" applies when there is no reasonable possibility of causation, no temporal relationship to event onset, or an alternate etiology (another cause) has been established.